`2026-10-21` names a Claude API version, the version identifier under which a request to the Claude API runs. In the Anthropic Go SDK, Anthropic's Go library for that API, release 2.0.0 was the first to use it. That release carries a `/v2` suffix in its module path, so both the install command and the import include it:

```bash
go get github.com/anthropics/anthropic-sdk-go/v2
```

```go
import (
	"github.com/anthropics/anthropic-sdk-go/v2" // imported as anthropic
)
```